Priya runs IT for a finance team that wants help mapping crypto transactions to ledger accounts. Before she approves the setup, she asks a practical question: will someone need database credentials, or will she have to install and maintain helper programs?

For the `tres-erp-rule-suggestions` skill in the TRES Finance plugin for Claude Code, the answer to both is no. The skill states: "All data fetching, validation, and rule application is done via the **tres-finance MCP server**. No scripts or database access required." The MCP server is the connection through which Claude reaches the Tres Finance platform. Reading the organization's wallets and accounts, validating, and applying the finished ERP rules all travel through that one server. What Priya needs to arrange is a working tres-finance MCP connection to the right organization; the skill checks that connection in its first step.